With the Compliance API, customers on Claude Enterprise and Claude Console can read their organization's Activity Feed from code. The Activity Feed is the organization's list of activity events, such as the creation of a Claude chat. The API serves security, legal, and compliance teams, who put it to three uses: auditing activity, retrieving or deleting content, and feeding events into downstream tooling. What a given caller can reach depends on the credential it holds, and the content endpoints serve Claude Enterprise data only.